Professor Nakamura added Clio to a settings file last week, yet setup shows a hollow circle beside it instead of a check mark. She wants to know whether it works.

The `cold-start-interview` skill in Anthropic's `legal-clinic` plugin (repository anthropics/claude-for-legal) separates two states. A connector listed in `.mcp.json` is *available*. One that is actually responding is *connected*. The skill says confusing them "destroys trust", so Claude must never report ✓ from configuration alone. It reports ✓ only after a successful test call, such as a list or search:

```
✓ [Integration] — connected (tested)
⚪ [Integration] — configured but not verified. Open your MCP settings to confirm.
✗ [Integration] — not found. [Feature] will fall back to [manual alternative]. [How to connect.]
```

Her ⚪ means Claude could not test Clio. It comes with a one-line how-to for confirming the connection.